For work in Google Display & Video 360 (DV360), the Claude marketplace lists a plugin containing 12 AI agent skills. Seven areas appear in the plugin's description: programmatic campaign planning, PMP deals, pacing, creative, Floodlight, reporting and experiments. Someone looking for this set of DV360 skills will find it under the name Display & Video 360 Skills - Automations.app.